The current Claude tokenizer arrived with Claude Opus 4.7 and changed how much text a token count represents. On it, 1M tokens, the context window of Claude Sonnet 5.6, holds roughly 555k words, or about 2.5M Unicode characters. Claude models that came before this tokenizer fit more into the same count, about 750k words per 1M tokens.